**The H323 Devices tag in the Zoom Meetings API**

H323 Devices is one of the 19 tags in the Meetings endpoint inventory that ships with the partner-built Zoom plugin for Claude. The file is `partner-built/zoom-plugin/skills/rest-api/references/meetings.md` in the GitHub repository anthropics/knowledge-work-plugins. This tag holds four operations for H.323/SIP devices, all relative to the base URL `https://api.zoom.us/v2`. Each line below gives the HTTP method, the path and the operation ID.

```
GET    /h323/devices             deviceList
POST   /h323/devices             deviceCreate
DELETE /h323/devices/{deviceId}  deviceDelete
PATCH  /h323/devices/{deviceId}  deviceUpdate
```

The first two list and create devices. The last two delete or update one device, identified by `{deviceId}`.